**Keeping host sockets away from a Claude Code runner**

Host sockets must stay out of reach of the user that a self-hosted Claude Code runner runs as when the runner uses the self-hosted Agent Proxy, a public beta. In Kubernetes or Docker, that means no host network and no mounted host socket or folder, which rules out such mounts through `hostPath`. On a VM, the user must not belong to groups such as `docker`, and the sockets under `/run` and `/tmp` are hidden by two lines in the example runner unit: `TemporaryFileSystem=/run:ro` and `PrivateTmp=yes`.